**Q: "batch_key not found" in scvi-tools. Does that mean I have too few batches?**

No, the number of batches isn't the listed cause. According to the scvi-tools data preparation reference in Anthropic's Bio-Research plugin, "batch_key not found" comes from a wrong column name. The `batch_key` argument names a column in `adata.obs`, the cell metadata DataFrame of your AnnData object, so the fix is to check `adata.obs.columns` and see what your batch column is really called.

```python
print(adata.obs.columns)

scvi.model.SCVI.setup_anndata(
    adata,
    layer="counts",
    batch_key="batch"  # Column in adata.obs
)
```

Replace `"batch"` with the name you find in that list if your dataset labels its batches or samples differently.